Writing no code by hand was a personal goal that DoorDash CTO and co-founder Andy Fang said he set for himself. To meet it, he tries to hand basically all of the writing to an agent, working mostly in the terminal and experimenting with the desktop app at times. The agent is Claude Code, and Fang described the arrangement to its creator, Boris Cherny, in the DoorDash installment of Anthropic's Office Hours series.